Six department heads at a small software company all ask the same assistant about hiring costs. Each phrases the question differently, and some leave out details that the operations manager, Grace, knows belong in it. She wants everyone to send the carefully worded version that she has already checked.

The assistant is a Python agent on the Claude Agent SDK, and recurring questions like this are the case for custom slash commands, which are prompt templates triggered by a short name such as `/budget-impact`. Grace's vetted wording goes into a markdown file in the project's `.claude/commands/` folder, and the heads type the short command rather than composing a complex prompt each time. Because all six run the same reviewed text, the requests become consistent and standardized.

The developer sets `setting_sources=["project"]` in `ClaudeAgentOptions` so that the commands load. The command improves the prompt that gets sent and adds no capabilities to the agent.